Aisha freelances across three client repositories and likes her background Claude Code tasks arranged by folder. A colleague's screen, arranged the standard way, shows rows without the colored words that begin each of hers, and she suspects one of the two installs is misconfigured.

Both setups are behaving correctly. Agent view, the research-preview session list that `claude agents` opens, changes the row summary according to how the list is grouped. When it is grouped by directory, each summary opens with the session's state as a colored word:

```text
Needs input · double jump or wall climb?
```

Her colleague uses the default grouping by state. There, the group header, such as "Needs input" or "Working", already names the state, so each row shows only the summary text.